**Timeline: running a twelve-week internship cohort in Claude Enterprise**

A company on Claude Enterprise (claude.ai) hosts eight summer interns and scripts the administration with the Admin API. Its user management endpoints reach members, invites, groups, group membership and, for reading only, custom roles. A Claude Console (Claude Platform) organization could follow just the invite steps below, because members and invites are the only resources in this set that both organization types share.

**Two weeks before the start.** The script creates a group for the cohort with `POST /v1/organizations/rbac_groups`. The path says `rbac_groups` rather than "groups", and it exists for Claude Enterprise only. The script then sends eight invitations, each a `POST /v1/organizations/invites`.

**One week before.** `GET /v1/organizations/invites` shows the status of the invitations, and `GET /v1/organizations/invites/{invite_id}` shows a single one. An intern backs out without having accepted, so `DELETE /v1/organizations/invites/{invite_id}` withdraws that invitation.

**Day one.** Seven people have accepted and are now members. Each is placed in the cohort with `POST /v1/organizations/rbac_groups/{rbac_group_id}/members`. A `GET` on the same path confirms the roster.

**Week four.** The coordinator spots a typo in the group's name. `POST /v1/organizations/rbac_groups/{rbac_group_id}` renames it.

**Week nine.** One intern transfers to another program, and `DELETE /v1/organizations/rbac_groups/{rbac_group_id}/members/{user_id}` takes that person out of the group.

**Week twelve.** The cohort ends, and `DELETE /v1/organizations/rbac_groups/{rbac_group_id}` deletes the group itself.